# Worked example: a dashboard and an announcement with Claude Tag

Jordan works in `#team-eng`, a public Slack channel with no guests, where Claude Tag (Claude running in Slack) is available. Claude is also a member of the public channel `#announcements`.

**The dashboard.** Jordan tags `@Claude` and asks for a release dashboard. Claude publishes it as a hosted page, a web page on claude.ai, and links it in the thread. Everyone with access to `#team-eng` can open it. The page remains up after the session ends, and a later request in the thread gets it updated.

**The announcement.** Jordan then writes, "post a summary of this thread in #announcements". A new top-level message appears there. This works because the request came from a public channel, which permits posting, replying, and reacting elsewhere. A private channel or group DM would have permitted none of those.

**The attribution.** Under the message is a line that links back to the thread and names the last person to address Claude in it:

```
Sent by Claude in #team-eng on behalf of @jordan
```

**A reply.** Sam comments under the announcement. Claude follows the thread it posted into, reads the comment, and responds in Jordan's `#team-eng` thread, not beneath the announcement. Such replies would stop reaching Claude while `#team-eng` included guests or was shared with another organization.

**The DM variant.** From a one-to-one DM, Jordan could get only new top-level posts, each after selecting **Approve and post**. The line would read "Sent by Claude, approved by @jordan". Sam's comment would never reach the DM, so Jordan would follow up by replying in the DM.